When a contract ends at an animation studio, a departures bot removes that person from every tool. Next week's list includes the IT lead, who also manages membership in the studio's Claude Enterprise (claude.ai) organization, and the bot's author wonders whether the usual removal call covers her.

It does not. Members who hold one of the administrative roles, `owner`, `membership_admin` or `primary_owner`, cannot be modified or removed through the Admin API. Those roles are assigned in claude.ai organization settings. An attempt to change such a member's role through `POST /v1/organizations/users/{user_id}` returns 400.

The bot should read each member's `role` first with `GET /v1/organizations/users/{user_id}`. For `user` and `managed` members it can proceed to `DELETE /v1/organizations/users/{user_id}`, which needs the `write:members` scope. For the three administrative roles it should hand the case to a person who works in claude.ai organization settings.